Win rate, cycle time, lead source, new contacts, stalled deals and deals by stage come from HubSpot. Refunds, transaction counts and revenue trend come from PayPal, Stripe or Square, while repeat purchase rate, orders and SKU-level revenue come from Shopify. Realized revenue that matches the books is QuickBooks data. Campaign revenue attribution plus campaign, e-commerce and audience-growth analytics are pulled from Mailchimp, inquiry volume and response times from Gmail or Microsoft 365, and recent ratings and review text through web research. This metric-to-tool assignment belongs to growth-pulse, a skill in Anthropic's Small Business plugin.